A recycling depot's developer is puzzled: her weighbridge integration uses dots everywhere, as in the operation `scale.log_weight` and the field `bin.id`. Can both stay as they are?

Only the field can. Custom tools in Claude Managed Agents (beta), the tools your own code runs, follow two separate naming rules. A tool's `name` takes letters, digits, underscores, and hyphens, 1–128 characters. Property names inside `input_schema` take letters, digits, underscores, dots, and hyphens, 1–64 characters. Dots are legal only in properties, which also have the shorter limit.

```json
{
  "type": "custom",
  "name": "scale_log_weight",
  "description": "Record the weight of a bin.",
  "input_schema": {
    "type": "object",
    "properties": {
      "bin.id": { "type": "string" }
    },
    "required": ["bin.id"]
  }
}
```

These rules also hold for tools that a self-hosted sandbox worker wraps from an MCP (Model Context Protocol) server, so check both kinds of name before declaring.